**Can idle and terminated share one `case`?**

*Refactoring our Claude Managed Agents stream reader in Go. Both status events mean "stop", so I'd like to merge them.*

Keep them apart, since only one is an unconditional exit. `anthropic.BetaManagedAgentsSessionStatusTerminatedEvent` always leaves the loop. `anthropic.BetaManagedAgentsSessionStatusIdleEvent` leaves only if its stop reason isn't `"requires_action"`, a value that means the session is waiting on you and streaming should continue.

```go
events:
for stream.Next() {
    switch event := stream.Current().AsAny().(type) {
    case anthropic.BetaManagedAgentsSessionStatusIdleEvent:
        if event.StopReason.Type != "requires_action" {
            break events
        }
    case anthropic.BetaManagedAgentsSessionStatusTerminatedEvent:
        break events
    }
}
```

The `events:` label goes on the `for stream.Next()` loop, which is how `break events` exits the loop rather than just the switch. The `stream` value comes from the beta call `client.Beta.Sessions.Events.StreamEvents`.